Earlier-turn blocks of type `thinking`, `redacted_thinking` or `connector_text` must survive into a fallback credit retry. Fallback credit is the Claude Platform beta in which a refusal returns a token that a retry on a fallback model redeems. The retry's `messages` has to match the refused request's, and the API handles these three block types itself, so the application does no filtering for the new model.